The advisor tool (a beta feature that lets an executor model consult a stronger advisor model) and compaction both change where the Claude API reports tokens. With either one enabled, some tokens appear only in `usage.iterations` and are missing from the top-level `usage` totals. Compute cost by summing over `usage.iterations` instead, and apply the advisor model's rates to entries of the `advisor_message` kind.